**Why one latency configuration does not fit every Claude model**

A platform team that serves several Claude models through one internal wrapper may want a single "fast mode" profile of its own: thinking disabled, effort varied by turn, and a countdown shown to the model. Each of these three ingredients depends on the model or on the other settings.

Start with thinking, the reasoning tokens a model spends alongside its reply. A setting that turns it off, or turns off only the up-front part, is accepted by some models at some effort levels. Other models reject it. A wrapper that sends the setting everywhere will therefore meet rejections, and it needs to record support per model and per effort level.

Per-message effort adds a second dependency. Effort controls how many tokens the model spends, and the per-message form changes it between user turns without losing the cached prefix. The thinking-off settings may not work together with it, so a conversation that raises effort for hard turns cannot assume that disabled thinking is also available. The combination has to be confirmed before it enters the profile.

The countdown is a signal, a count that the model sees and paces itself to. Task budgets, last-call messages and displayed elapsed time all belong to this group. On some models, text from the harness (the code driving the loop) that lands within a tool result or immediately follows one is read as a possible prompt injection. Each target model's migration guidance should be read before any signal is switched on for it.

The wrapper is better built as a per-model table of permitted settings, each tested on the eval.